**Q: I just installed Anthropic's code-modernization plugin for Claude Code. How many ways can it actually build the new system, and how do I pick?**

There are three build commands, and the plan the plugin writes for you recommends one of them.

```
modernize-uplift <name> [source-version] [target-version]
modernize-transform <name> [module] [target-stack]
modernize-reimagine <name> [target-vision]
```

Use `modernize-uplift` when you stay on the same technology and move to a newer version. Use `modernize-transform` when you move to a new technology one module at a time while the old system keeps running. Use `modernize-reimagine` when you want a rebuild on a new architecture. In each command, `<name>` is the short label you chose for the system. The plugin is distributed through the `claude-plugins-official` marketplace.